**My key has `write:claude_tag`, so why would one particular Bundle be off limits? It's the one tied to on-call.**

The scope isn't the obstacle. Certain Bundles can't be changed by the Claude Tag API at all, and the Bundle that a Claude Tag on-call setup attaches is one of them. To change it, including the domain entries that allow or block Claude's requests to hosts, work in claude.ai. The on-call Bundle is an example of this category and not necessarily the only case, so a script that edits many Bundles shouldn't assume that all of them accept changes. The Claude Tag API is in beta and is offered to Claude Enterprise organizations only.